# Naming note: the identifiers for marking and monitoring, by SDK language

Teams that serve Claude to end customers often write onboarding in one language and monitoring in another. For Enterprise Frontier Safeguards (EFS) and zero data retention (ZDR) on Claude Platform, three identifiers matter, and two change spelling by SDK.

| Purpose | Default name | Language variants |
| --- | --- | --- |
| Beta for creating and marking | `platform-efs-attestation-2026-11-05` | Passed as written |
| Field that carries the mark | `policy_attestations` | Java, PHP: `policyAttestations`; C#, Go: `PolicyAttestations` |
| Status | `programs.efs.status` | C#, Go: `Programs.Efs.Status` |

## Onboarding side

A mark states that an end customer is eligible, and it is placed on the customer's user profile. One create request can both make the profile and mark it, provided it includes the beta and the attestations field. From an SDK or the CLI, use the beta create method and pass the beta to it. A PHP onboarding service therefore sets `policyAttestations`, while a C# one sets `PolicyAttestations`.

No ZDR variant of either item is required. The beta and the attestations are the same whether the customer is getting EFS or ZDR.

## Monitoring side

The shared mark explains why a ZDR customer's status sits under a name containing `efs`. A C# monitor reads `Programs.Efs.Status` for ZDR customers, and it should do so on a schedule. Anthropic can decline or withdraw ZDR for a marked customer, and the ZDR workspace might still serve that customer with no error, so working requests prove nothing about ZDR. The field also doesn't show every refusal. When Anthropic tells the platform to stop ZDR for a customer, the platform does so whatever the field says.